Citation display for Claude's web fetch tool depends on what happens to the API output before end users see it. Output that is displayed directly should include citations to the original source. Output that the developer modifies first, including by reprocessing it or combining it with the developer's own material, should show citations as appropriate based on consultation with the developer's legal team. Web fetch citations are off by default and are turned on with `"citations": {"enabled": true}`.